Nothing is dropped when a mounted GitHub repository contains a skill called `code-review` and the agent already has an attached skill by that name. A cloud session in Claude Managed Agents (beta) offers both, presenting each under a separate path. The result is identical if the duplicates come from two mounted repositories. Skills set in the agent's `skills` array and skills discovered in a repository's `.claude/skills` directory coexist.